**Strong fits for programmatic tool calling (Claude API)**

Programmatic tool calling lets Claude run tool calls from a script in a code execution container, with tool version `code_execution_20260120` or later. Three workload types suit it well. The first is fan-out or parallel operation across many items, such as checking 50 endpoints or looking up 20 records. The second involves large tool results that code can filter, aggregate or summarize before they reach Claude's context. The third is agentic search and retrieval, where iterative querying and result filtering make up most of the workflow.